**Q: I'm new to this and never know whether my numbers belong in a bar chart, a line chart or something else. Am I right that Claude for PowerPoint will choose one for me?**

Yes. Anthropic's changelog says that Claude for PowerPoint "picks a chart that fits your data." The choice of chart is made by Claude, and it is based on the data that you are presenting. Anthropic listed chart selection in the same entry that announced that Claude for PowerPoint builds several slides at once, alongside two other behaviors: following the look and conventions of the deck or template that you add to, and starting from your templates.